Step 3 of the cash-flow-snapshot skill in Anthropic's Small Business plugin produces adjusted inflow dates. As its worked example shows, the expected receipt date of each invoice is the due date plus that customer's historical mean payment lag, meaning the average number of days the customer has paid after the due date. In the sample data, Acme Corp's USD 8,400 invoice is due Apr 10, and an 18-day mean lag moves it to Apr 28.